# Worked example: budgeting requests for a plugin audit

An administrator of a Claude Enterprise organization wants to use the Plugins API to read the installation settings of 900 organization-owned plugins. An installation setting says who can use a plugin. How long will the audit take?

**Step 1: list the plugins.** List endpoints return 20 rows when `limit` is omitted, accept no value below 1, and sort newest first. For plugins, installation settings, and shares the ceiling is 100. For versions and marketplaces it is 1,000. At the default, 900 plugins need at least 45 calls to `GET /v1/organizations/plugins`. With `limit=100` they need at least 9.

**Step 2: read the settings.** Each plugin costs at least one call to `GET /v1/organizations/plugins/{plugin_id}/installation_settings`, which adds 900 and brings the total to at least 909.

**Step 3: divide by the budget.** Every `GET` endpoint, along with marketplace validation, shares a limit of 300 requests per minute per organization. The audit therefore fills three one-minute budgets and spills into a fourth. Follow-up writes, such as setting or removing an installation setting, draw on a smaller limit of 60 per minute.

**Step 4: account for other callers.** A second key adds nothing, because usage is summed over all of the organization's keys. Any other job calling the Plugins API slows the audit, while the organization's other Admin API limits are separate and unaffected. When a read passes `organization_id`, it is charged to the organization in which the key was created, or to the parent organization when the key has no organization of its own.

**Step 5: handle overruns.** A request past the limit returns `429 Too Many Requests`, and `retry-after` holds the wait in seconds. The `anthropic-ratelimit-requests-*` headers on that `429` describe whichever limit refused the request.